Agents, environments, skills, memory stores and deployments in Claude Managed Agents can be defined as files in a repo and then created or updated from those files. The resulting IDs are written to `claude-lock.json`, a lockfile meant to be committed by the developer. The command that does this work is `ant apply`, and it needs an `ant` CLI at version 1.30.0 or above.